The deployment script for a bakery's production planner obtains an access token through Workload Identity Federation and then stores it in `ANTHROPIC_API_KEY`, because that was the only Claude variable the script's author knew. A reviewer flags the line as suspicious.

An access token has its own slot in the Anthropic C# SDK. `AnthropicClient`, the SDK's client for the Claude API, has an `AuthToken` property meant for access tokens, including those that federation issues, while `ApiKey` is meant for a Developer API key. The environment variable matching `AuthToken` is `ANTHROPIC_AUTH_TOKEN`, and the property has no default value.

The fix is to have the script write the token to `ANTHROPIC_AUTH_TOKEN` and let the C# planner pick it up:

```csharp
using Anthropic;

// Reads ANTHROPIC_AUTH_TOKEN from the environment
AnthropicClient client = new();
```

Setting the `AuthToken` property directly in code is the alternative.